**Worked example: tracing a failing `claude-1.3` call**

A developer inherits a script that sends requests to the Claude API's Messages API. It has not run for a long time, and now each call returns a 404 `not_found_error`. The script's configuration contains this field:

```json
{
  "model": "claude-1.3"
}
```

*Step 1: interpret the error.* On the Claude API, the Messages API answers a request for a retired model with a 404 `not_found_error`. Retired means that the model is no longer available for use, so the developer checks the status of the model ID.

*Step 2: look up the dates.* `claude-1.3` belongs to the Claude 1 family. Anthropic gave notice on September 4, 2024, to developers using Claude 1 and Claude Instant models, and both families were retired on November 6, 2024.

*Step 3: rule out sibling versions.* The developer wonders whether `claude-1.2` might still respond. It would not. All four Claude 1 IDs, `claude-1.0`, `claude-1.1`, `claude-1.2` and `claude-1.3`, share the November 6, 2024 retirement date, and requests to each of them fail.

*Step 4: choose the replacement.* Whichever Claude 1 version an application used, the recommended replacement is `claude-haiku-4-5-20251001`. The developer edits the configuration:

```json
{
  "model": "claude-haiku-4-5-20251001"
}
```

*Step 5: test.* The developer runs the script's usual inputs against `claude-haiku-4-5-20251001` and reviews the results before putting the script back on its schedule.